**Naming an IAM role for a Managed Agents agent in Terraform**

Up to 2048 characters are allowed for the IAM role ARN that a Terraform configuration supplies as the execution principal of a Claude Managed Agents agent. The documented example has the form "arn:aws:iam::123456789012:role/my-agent-runner". With the Anthropic Terraform provider, this ARN goes on the `anthropic_beta_agent` resource, in the optional string `role_arn`, found under the `aws_role` block of `execution_identity`.

```terraform
execution_identity = { aws_role = { role_arn = "arn:aws:iam::123456789012:role/my-agent-runner" } }
```